Six groups of tasks stand between a candidate accepting a job and finishing their first 30 days: paperwork; payroll and benefits; access and accounts; equipment; people and schedule; and learning. Each line in them is meant to carry a date and the person responsible, and Claude is told to produce the list at the moment the business owner chooses a candidate. These instructions come from the onboarding reference of hiring-screener, a skill in the Small Business plugin that Anthropic publishes in its anthropics/knowledge-work-plugins repository on GitHub.